To check a connector's block from a shell, a Claude Enterprise organization sends the directory listing ID in the URL along with a version header, the beta header and a bearer key. An Admin API key with `read:connectors` is one accepted credential. Claude Platform (Claude Console) organizations and organizations with HIPAA readiness enabled cannot make this call, which targets Get Connector Request Block in the Claude API's beta Connectors API:

```bash
curl https://api.anthropic.com/v1/organizations/connector_request_blocks/$DIRECTORY_CONNECTOR_ID \
    -H 'anthropic-version: 2026-10-21' \
    -H 'anthropic-beta: ce-connectors-2026-09-16' \
    -H "Authorization: Bearer $ANTHROPIC_API_KEY"
```